**Trust conditions on `anthropic-efs-${RoleDigest}-transcripts`: what must a caller match?**

In the Enterprise Frontier Safeguards (EFS) CloudFormation template for a customer-held Amazon S3 bucket, the caller has to be an Anthropic role in AWS account `804820989669` that belongs to Anthropic's AWS organization (`aws:PrincipalOrgID`). Its name must match `anthropic-storage-broker-*`, and it must have no path:

```yaml
ArnLike: {"aws:PrincipalArn": "arn:aws:iam::804820989669:role/anthropic-storage-broker-*"}
ArnNotLike: {"aws:PrincipalArn": "arn:aws:iam::804820989669:role/*/*"}
```

The session must also set one of three source identities, the label that names its purpose: `anthropic-efs-transcripts`, `anthropic-efs-transcripts-removal` or `anthropic-efs-transcripts-check`. A matching `sts:ExternalId` is required too. These conditions apply together, so being in the right account is not enough.